SEP-2567 (created 2026-03-11) relies on Model Context Protocol (MCP) version negotiation for mixed deployments. A client that supports both protocol versions speaks the old one to a server that has not migrated off sessions and the new one to every other server. The proposal avoided shipping a version in which clients support both modes simultaneously, because a client cannot cache list endpoints if any connected server might be session-scoped.